dv-program-context is a skill included in the DoubleVerify plugin for Claude, which the Claude marketplace marks as Beta. It is used whenever a DoubleVerify (DV) data tool requires a `program_id` argument. The skill establishes which PIAM program to use for the current chat, and it does so by calling `list-my-programs` and confirming the choice with the user.